**Parsing a Messages API response: how do I find what Claude fetched and match it to the call?**

A web fetch produces two blocks in the response's `content`. First comes a `server_tool_use` block named `web_fetch`, with the address in `input.url`. A `web_fetch_tool_result` block follows, and its `tool_use_id` equals the call's `id`, which is how you pair them.

```json
{
  "type": "web_fetch_tool_result",
  "tool_use_id": "srvtoolu_01234567890abcdef",
  "content": {
    "type": "web_fetch_result",
    "url": "https://example.com/article",
    "content": {
      "type": "document",
      "source": {
        "type": "text",
        "media_type": "text/plain",
        "data": "Full text content of the article..."
      },
      "title": "Article Title",
      "citations": { "enabled": true }
    },
    "retrieved_at": "2025-08-25T10:30:00Z"
  }
}
```

The outer `content` is a `web_fetch_result` with `url`, `retrieved_at` and an inner `content`. That inner field is a `document` block holding `source`, `title` and `citations`.